**Decision guide: which part of Anthropic's May 2024 terms notice concerned which reader?**

Anthropic's Help Center article about the Consumer Terms of Service update effective May 1, 2024 carried one policy change and two pieces of product news about Claude. Different readers had reason to look at different parts.

**A subscriber who bought Claude Pro via an app.** The policy change was written for this case. Claude Pro is a subscription to one of Anthropic's consumer services, and it was the example that the article named. For subscriptions purchased via an app, the revised terms made clearer how to pay for the subscription and how to manage it. Anthropic encouraged users to read the full updated terms, since the article gave only the high-level picture.

**A person who wanted Claude on a mobile device.** The relevant item was the app announcement. The article reported that Claude was available as an iOS app, distributed through the Apple App Store.

**A business hoping to get more done.** The article pointed these readers to the Team plan, which it described as new at the time. The plan was presented as an option for businesses that wanted to raise their productivity by collaborating with Claude.

| Reader's situation | Relevant item in the article |
|---|---|
| Bought a consumer subscription, such as Claude Pro, via an app | Clarified terms on payment and subscription management |
| Wanted Claude on iOS | The app in the Apple App Store |
| Business seeking higher productivity | The new Team plan |